Live employee records, synced straight from the HR systems that companies themselves run, are the raw material for the compensation benchmarks that Ravio describes in its Claude marketplace listing. The intended users of those benchmarks are People and Reward teams. In the listing's own wording the benchmarks are "trusted", and every insight Ravio produces comes with a transparent methodology behind it.